**One pod at `1/2`, or a route name missing**

A gateway pod that reports anything but `2/2` under `READY` means a Helm-deployed Claude Enterprise MCP tunnel doesn't yet match the expected output. The same goes for `relay authenticated` lines in the `tunnel-client` log that omit your route names, and for any `at capacity` line there. These three items together make up the connection check. Clearing all of them is progress, but a wrong domain or certificate can still be in place, and only the later tool call rules that out.